The organizer of a film festival hits an unexplained failure in the scheduling agent and forwards a screenshot. The developer wants to raise it with Anthropic but has only that image and a rough memory of the steps.

What identifies the failed call is already in the response. Error bodies from Claude Managed Agents (beta) contain `type`, `error` and `request_id`, with the last one at the top level rather than inside the `error` object. A value looks like `req_011CRv1W3XQ8XpFikNYG7RnE`. Including it in an issue report allows Anthropic to trace that request end-to-end.

For the festival app, this means capturing the field at the moment of failure. In Python, with the parsed JSON in `body`:

```python
print(body["request_id"], body["error"]["type"])
```

Showing the ID on the error screen would also have put it into the organizer's screenshot.